An organizer of online cooking workshops hands her developer, Samuel, three requests: typed messages during class, a saved copy of each class, and captions on screen. He wants to know where each feature lives. In the Zoom Video SDK for Web, as the Zoom plugin's video-sdk/web skill lays it out, each feature has its own client object that an accessor method returns:

- `getChatClient()` gives the ChatClient, for sending and receiving messages.
- `getRecordingClient()` gives the RecordingClient, for cloud recording.
- `getLiveTranscriptionClient()` gives the LiveTranscriptionClient, for live captions.

Cloud recording carries a condition: it is host only, so Samuel's recording controls are for the session host. The skill's guides for the three features are `examples/chat.md`, `examples/recording.md` and `examples/transcription.md`.